"Custom Meeting UI (Web)" is a use-case guide in the Zoom plugin, a partner-built Claude plugin kept in Anthropic's GitHub repository anthropics/knowledge-work-plugins. The guide covers building a custom video user interface around a real Zoom meeting in a web application. Its file is `partner-built/zoom-plugin/skills/general/use-cases/custom-meeting-ui-web.md`. The Zoom plugin as a whole is meant for planning, building and debugging Zoom integrations.